**Q: My company already pays for Claude. If I sign up with my work email, do I end up with a separate personal account, or can I get into the company one somehow?**

You may be able to join the company one directly. Claude has a feature called organization discovery: when you start the sign-up flow with a work email address, it lets you find your company's existing Team or Enterprise plan organization and join it instead of creating a separate personal account. Depending on how the organization is configured, you either request to join or are added automatically.

Two conditions apply. An admin has to enable organization discovery before it is available, and it is unavailable for organizations that have single sign-on (SSO) enabled.